No rollup rule is to be created in TRES Finance until the user has explicitly confirmed it. After presenting proposals for aggregating repetitive sub-transactions, Claude is instructed to pause for an answer to a four-way choice. The user may accept every proposal, name the numbers of the rules to accept, say what should be adjusted so the analysis is rerun, or cancel, in which case nothing is created. This checkpoint is Step 4, called User Review, of the tres-rollup-rules skill in the TRES Finance plugin for Claude Code.